`merchant_tools.py`, part of `merchant_agent_sdk` in anthropics/commerce-agents, registers the contracts in `merchant_agent.tools.registry`, descriptions and schemas included, with two exceptions: `load_skill` and `run_analysis`. Every call is executed through `MerchantToolExecutor`. The options allow-list the registered names under `permission_mode="dontAsk"`. The only built-in tool mounted is `Skill`, joined by `Task`, the delegation transport, when analysis is enabled.